A single wholesale order, such as 40 units at once, can make a slow seller resemble a bestseller for exactly one week, and a reorder based on that spike buys too much stock. To avoid this, Claude is told to compare the daily sales rate over the past 7 days with the rate over the past 28 days and, whenever they differ by more than 50%, to review the individual orders before recommending anything. The rule belongs to the inventory-planner skill, which ships in Anthropic's small-business plugin.